An engineer at a warehouse is building a tool that answers "how many pallets are in bay 4?" The natural answer is a single number, yet she has been packing it into an object with one key.

SEP-2106, a Model Context Protocol (MCP) proposal created on 2026-01-06 and now Final, makes that packing unnecessary. A tool result's `structuredContent` field may hold any valid JSON value that conforms to the tool's `outputSchema`, the schema that describes its output:

- Objects: `{ "key": "value" }`
- Arrays: `[1, 2, 3]` or `[{ "id": "abc" }, { "id": "xyz" }]`
- Primitives: `"string"`, `42`, `true`, `null`

Her tool can therefore return `42` directly. One obligation comes with it. Clients written before the SEP may reject non-object values, so servers using array or primitive `structuredContent` MUST also emit a `TextContent` block containing the serialized JSON. The current MCP specification remains the authority on requirements.